# Design note: administrator access during a single sign-on cutover in Claude for Government

Connecting single sign-on changes how people in a Claude for Government tenant (an agency's deployment) get in, and that includes the tenant administrator making the change. Four behaviors shape how to handle the cutover.

**The emailed link comes first and stays.** Before single sign-on exists, a tenant administrator enters an email address, selects **Email me a sign-in link**, and follows the link from the inbox. Once single sign-on is in place, that link remains available to administrators as a fallback. It carries one condition: it works for addresses at a verified domain.

**An OIDC connection is immediate.** In the setup wizard's **Single sign-on** step, the administrator supplies the OIDC provider's details and selects **Connect**. From that moment the connection governs everyone, the connecting administrator among them. The check to run is **Test sign-in**, and the time to run it is before signing out.

**Sign-in has a fixed direction.** People must start at a Claude app or at the web portal, and from there they are sent on to the agency's identity provider. Instructions given to members should therefore name a Claude app or the portal as the place to begin.

**A tenant should have more than one administrator.** In the portal's tenant view, **Admins** under **Settings** shows who the tenant administrators are. Keep two or more on that list.

A cutover that respects these behaviors runs in this order: confirm that **Admins** has at least two names, confirm that administrators' addresses are at a verified domain, select **Connect**, select **Test sign-in**, and only then sign out.